A product designer wants users to see what the analyst is doing during a long research run, but the chat channel accepts only message text.

The Chat SDK × Claude Managed Agents quickstart (anthropics/claude-quickstarts) faces this limit, since the Chat SDK web adapter v1 carries no tool or data parts. Progress therefore takes a second lane instead of `thread.post`. The bridge to Managed Agents reports events through the `TurnHooks.activity` callback: `agent.tool_use` with a short input hint, `agent.tool_result`, `agent.thinking`, `span.model_request_start` and retries. `src/app.ts` fans them out per thread on this route:

```
GET /api/activity?conversation=...
```

The page tails it with an `EventSource` while a turn runs. The feed stores nothing, so a tab that attaches mid-turn sees only the rest of that turn.